Claude Code, Claude Cowork and Claude are the three forms of Claude that Anthropic's guide "The Founder's Playbook: Building an AI-Native Startup" describes as being in full use at the Launch stage. Each produces outputs that become inputs for the other two. Claude Code builds the product, Claude Cowork builds the company around it, and Claude helps operationalize the product and organizational knowledge. Anthropic argues that this is what makes the ultra-lean startup model structurally possible.